A developer who wants specialized agents to explore a codebase, design an architecture and review the quality of the work, all within one feature development workflow, can find that combination in the Claude marketplace. The plugin that offers it is called Feature Dev, and its page is claude.com/marketplace/plugins/feature-dev.